A civic-tech site has `claude-opus-5-6` trace one zoning dispute through years of council minutes. Partway through, the server summarizes the conversation, and the developer expects the token allowance to refill. It does not.

With task budgets on the Claude API (beta, header `task-budgets-2026-03-13`), the budget belongs to the agentic turn: everything done in response to one user message without tool results. Server-side compaction, the summarizing step, does not reset the budget during a turn. Tokens the turn consumed before the compaction still count, so `total` in `task_budget` has to cover the work on both sides of it.

Tokens from before the turn do not count, even when a compaction at the start of a turn summarizes them. Today that exclusion applies only to the budget carried across a server-side compaction. Earlier turns' history still counts while it remains in the context.